Months ago, the maintainer of a garden-design advisor wrote handlers for each way a Claude response can stop, following the guidance of the features the app used then. She has since turned on token-based resumption and now finds two sets of instructions for the same stop.

The rule on Claude Platform settles the conflict. Once a request enables Resumable Messages (beta, header `resumption-2026-10-08`), the Resumable Messages troubleshooting fixes take the place of whatever steps another feature prescribes for that stop. These fixes cover an unfinished turn with no token, a resuming request that fails, repeated output in a stream, and the `resumption_` error codes. Their reach is tied to the request, so her handlers should check whether a given request enabled Resumable Messages before choosing which steps to run.